# Troubleshooting: `Bypass permissions was requested at launch and ignored`

**Where it appears.** You were in a Claude Code session running in `bypassPermissions` mode, pressed `←` to open agent view (research preview), and dispatched a new background session. The new session shows this notice and starts in Manual mode.

**Background.** `bypassPermissions` is the most permissive mode in Claude Code. The ranking starts with plan, continues with Manual and `dontAsk`, then `acceptEdits` and auto (each of which counts as more permissive than the other), and ends with `bypassPermissions`. Because that last mode lets a session you aren't watching act without approval, a background session can start in it only when your acceptance of the bypass disclaimer is on record.

**Cause.** From an agent view opened with `←`, the new session takes the mode of the session you came from when the target directory's `permissions.defaultMode` doesn't apply. It can drop to Manual mode instead when your acceptance of the disclaimer is stored only in `.claude/settings.local.json` or in a `--settings` file.

**Options.**

- Keep working in Manual mode.
- Add the acceptance to `~/.claude/settings.json`.

**Related: opening the view in bypass mode from a shell.** These two commands are equivalent:

```bash
claude agents --dangerously-skip-permissions
claude agents --permission-mode bypassPermissions
```

If you haven't accepted the disclaimer before, either command displays it. Accepting applies `bypassPermissions` to the sessions you launch from that view.